**Starting and iterating the tool loop in Go**

*Claude Go SDK. Tools `getWeather` and `calculateSum` are already built with `toolrunner.NewBetaToolFromJSONSchema`. How do I run them and loop over the results?*

Call `client.Beta.Messages.NewToolRunner` to create the tool runner, a beta helper that handles the request/response cycle. The tools come first, as a `[]anthropic.BetaTool` slice. The second argument is `anthropic.BetaToolRunnerParams`, whose `BetaMessageNewParams` field holds the model, token limit and messages. Range over `runner.All(ctx)`, which yields a message and an error, and test `err` on every step.

```go
client := anthropic.NewClient()
ctx := context.Background()

runner := client.Beta.Messages.NewToolRunner(
	[]anthropic.BetaTool{getWeather, calculateSum},
	anthropic.BetaToolRunnerParams{
		BetaMessageNewParams: anthropic.BetaMessageNewParams{
			Model:     anthropic.ModelClaudeOpus5_6,
			MaxTokens: 1024,
			Messages: []anthropic.BetaMessageParam{
				anthropic.NewBetaUserMessage(anthropic.NewBetaTextBlock(
					"What's the weather like in Paris? Also, what's 15 + 27?",
				)),
			},
		},
	},
)

for message, err := range runner.All(ctx) {
	if err != nil {
		log.Fatal(err)
	}
	fmt.Println(message)
}
```